A dashboard for a SaaS team has a "Review" button that should hand a task to an agent session that already exists. The developer typed `events.send`, which is not the SDK's name for the method. In Claude Managed Agents, input reaches a session as an event, and the Ruby SDK method is `send_`, with a trailing underscore so that it does not shadow `Kernel#send`.

```ruby
client.beta.sessions.events.send_(
  session.id,
  events: [{
    type: "user.message",
    content: [{type: "text", text: "Review the auth module"}]
  }]
)
```

The session ID comes first as a positional argument. `events:` is an array, and this one holds a single `user.message` event whose `content` is an array with one `text` block. To show the agent's reply, the dashboard opens the session's event stream before making this call.